**Our `allowedEgressHosts` list is tight, so Claude Code can't fetch plugin updates in Claude Desktop 3P Code sessions. Correct?**

Incorrect. In Claude Desktop on third-party (3P), Claude Code sends its automatic plugin update requests from outside the sandbox, so `allowedEgressHosts` places no limit on them. It contacts these hosts:

* Each marketplace's own host, using the user's Git credentials
* A different host for a plugin's files, when the marketplace names one
* `downloads.claude.ai` for Anthropic's official marketplace, falling back to GitHub if that request fails
* `api.anthropic.com` for Anthropic's list of plugins

To stop the updates, set `disableAutoUpdates` or `disableNonessentialTelemetry` to `true`, or `userPluginMarketplacesEnabled` to `false`. Each key has a further effect, such as halting Claude Desktop's own updates.